Embedding a Zoom meeting in a container takes one client and two awaited calls wrapped in try/catch. The join call needs `signature`, `sdkKey`, `meetingNumber`, `userName` and lowercase `password`. The init call before it takes the container as `zoomAppRoot`, plus `language`, `debug: true` for debug logging, `patchJsMedia: true` and `leaveOnPageUnload: true`. The client must not be recreated on every render; it is made a single time. This is the pattern of the Zoom Meeting SDK Component View quick start.

```javascript
// Create client instance (do this ONCE, not on every render!)
const client = ZoomMtgEmbedded.createClient();
```